**Setting up a database connection for one subagent and cleaning up afterward**

Suppose a Claude Code subagent named `db-agent` needs a connection prepared before it works, and cleanup should happen when subagents finish. Put two command hooks in `settings.json`. Restrict the setup script to that agent by giving it a matcher, and leave the matcher off the cleanup script. The setup belongs under `SubagentStart` and the cleanup under `SubagentStop`:

```json
{
  "hooks": {
    "SubagentStart": [
      {
        "matcher": "db-agent",
        "hooks": [
          { "type": "command", "command": "./scripts/setup-db-connection.sh" }
        ]
      }
    ],
    "SubagentStop": [
      {
        "hooks": [
          { "type": "command", "command": "./scripts/cleanup-db-connection.sh" }
        ]
      }
    ]
  }
}
```